**Getting a Server-to-Server OAuth token for a Zoom WebSocket**

A Zoom WebSocket connection needs a valid Server-to-Server OAuth access token. To get one, the example client sends a POST to `https://zoom.us/oauth/token` carrying `grant_type: 'account_credentials'` and `account_id`. The Content-Type is `application/x-www-form-urlencoded`, and the Authorization header is `Basic` followed by `clientId:clientSecret` encoded in base64. From the response it keeps `access_token` and turns `expires_in` into an expiry timestamp:

```javascript
this.tokenExpiry = Date.now() + (response.data.expires_in * 1000);
```

These steps make up `getAccessToken()` on `ZoomWebSocketClient`, the complete example in the partner-built Zoom plugin within Anthropic's knowledge-work-plugins repository.